A software architect designing a help desk tool is unsure whether one AI process should do everything or whether the work should be split into separate jobs. Tidio, the e-commerce customer service company behind the Claude-powered Lyro agent, chose to split it. According to Anthropic's customer story, Tidio developed a system of agents: different Claude instances working together behind the scenes, each with its own task. Tidio CTO Marcin Gwizdała gave two examples of those roles: "One agent rates the conversation, another summarizes it, creating a network of specialized AI processes." For the architect, Tidio's design shows conversation rating and conversation summarizing assigned to separate Claude instances rather than to a single one.